`client.beta.organization.telemetryDestinations.workspaces.list` is the beta method in the Anthropic TypeScript SDK that lists the workspaces of a telemetry destination. It expects `destinationID` as the first argument and an object of request parameters as the second. The request is GET /v1/organizations/telemetry_destinations/{destination_id}/workspaces, and the return type is `BetaTelemetryDestinationWorkspacesPageCursor`. In this example `client` is an SDK client.

```ts
const workspaces = await client.beta.organization.telemetryDestinations.workspaces.list(
  destinationID,
  { ...params },
);
// BetaTelemetryDestinationWorkspacesPageCursor
```